Read-only access in a Claude Tag Bundle is granted one github.com repository at a time. Wildcard entries (`owner/*`, `host/owner/*`) and GitHub Enterprise entries such as `host/owner/repo` fit only the write access list, `repositories`. In the beta Claude Tag API for Claude Enterprise organizations, the single form that `read_only_repositories` accepts, and that also works for write access, is `owner/repo`, such as `acme/api` for a GitHub organization named `acme`.